Twenty-four months was the horizon Anthropic gave for a wave of AI-discovered bugs. Within that period, the company predicted, vast numbers of flaws that had gone unnoticed in code, possibly for years, would be uncovered by AI models and chained into working exploits. Pointing to the fast progress of AI, Anthropic also expected that it would not be long before models of similar capability to Claude Mythos Preview were widely available. Both predictions appear in Anthropic's post "Preparing your security program for AI-accelerated offense."